**`allowManagedPermissionRulesOnly` and plugins in Claude Desktop**

`allowManagedPermissionRulesOnly` is a key in an organization's Claude Code managed settings, such as `managed-settings.json`. Claude Desktop v3.1623.4 (2026-10-22) changed how it affects plugins that the app loads. A plugin can pre-approve tools, but when the managed settings set this key, the plugin asks before using those tools. The change was listed among the release's general changes to the app.